A retail chain's platform team creates a Claude Platform workspace for each new product, and it has chosen not to have Anthropic staff review safety findings. It keeps a wiki checklist reminding people to change the setting by hand, and the step sometimes gets skipped.

The setting is Anthropic Human Review, Anthropic's review of what its automated safety monitoring finds. Enterprise Data Controls, in beta on Claude Platform, allows turning it off on Anthropic-managed storage. An Organization Admin configures it per workspace on the Data retention page at `https://platform.claude.com/data-controls/retention`. A change can take up to 2 hours to apply, so the team shouldn't assume it is in force immediately.

To retire the checklist, the team sets a workspace policy on that same Data retention page. The policy enforces Anthropic Human Review settings across the organization's new workspaces.